The commerce-prompt-caching skill in the commerce-builder plugin (anthropics/commerce-agents) covers the reference's request pattern: static text and tools built once per process, a context message per turn, append-only history, and three cache marks. It applies to an agent that builds its system text or tools per request and shows no cache reads on turn two. The implementation is in `commerce_common/prompt_assembly.py`, in `build_dynamic_context` in the role's `prompt.py` (the role being shopping or merchant), and in a byte test in `tests/test_role_registries.py`.